**Briefing: the limits of the Binder Gauntlet PD-L1 sample**

*Subject.* Binder Gauntlet, a skill in the GitHub repository anthropics/life-sciences, walks a user from a public target structure to a checked panel of miniprotein binder designs. Its sample target is human PD-L1, and this briefing sets out where that sample stops.

*The construct.* The chain designed against is the bare IgV domain of PD-L1, residues 18–132. It carries no glycans, it has no membrane, and there is no PD-L2 to be selective against.

*Targets left uncovered.* The sample does not exercise a face that is membrane-proximal or shielded by glycans. Nor does it cover multi-domain or flexible targets, targets lacking a complex structure from which a site can be argued, or targets that structure predictors have rarely seen. In the README's words, "All of those are harder, and most real targets are at least one of them."

*Optional additions.* Selectivity can be brought in through the control panel. The human PD-L2 IgV domain, from UniProt Q9BQ51, is the optional paralogue or counter-target, and the user picks its domain boundaries from the entry's annotation. For cross-reactivity across species, which is check A6 of the gauntlet, the mouse and cynomolgus PD-L1 IgV domains are taken from UniProt and added by the same method.

*Own targets.* A team that moves beyond the sample keeps its files elsewhere, since the sample README states: "Your own target files are never checked in to this repository."